**How to keep Claude Tag threads reviewable**

Claude Tag, which is Claude in Slack, runs each task in its own thread and will run as many threads as you start. Your ability to review does not grow at the same rate. Any thread that needs your judgment has to pass through you, one after another, so aim to start threads at about the pace you can review them. Three conventions keep the queue manageable.

1. **Give each project its own channel.** All of a project's threads then live together with its working context. Opening the channel shows you the project's state at a glance.

2. **Review in batches.** Go through several threads in one sitting. Each time you come back to the work, you have to reload the context, so four threads handled together cost less than the same four handled at four different times of day.

3. **Mark what is finished.** Add a ✅ reaction to any thread that you consider done. If you have a digest routine, tell it to skip threads with that mark. A routine is standing work that you set up in the channel where it should post, and you can phrase the instruction like this:

```text
@Claude in the digest routine, skip any thread that has a ✅ reaction.
```

Marking threads closed is easier when each task began with a definition of done, meaning an end state that someone can verify. A task without one yields an open-ended report, and its thread stays open while you decide what to do with it.